A platform engineer published a plugin to the company catalog an hour ago, and the onboarding script still can't find it. The script runs `claude plugin install <name>` with only the plugin's name, and she is about to add a wait-and-retry loop.

Waiting doesn't make the command fetch anything new. Without a marketplace name (a marketplace is a catalog of plugins), `claude plugin install` searches the catalogs Claude Code already has and doesn't refresh them first. The in-session `/plugin install` does slightly more, refreshing only marketplaces that have auto-update on.

Naming the marketplace makes Claude Code refresh it before looking the plugin up. In a session:

```text
/plugin install <name>@<marketplace>
```

In the script:

```shell
claude plugin install <name>@<marketplace>
```

There are cases where that refresh doesn't run, such as when the machine is offline.